When a fast mode request to Claude is refused and the automatic retry on a second model fails, look at the `speed` setting first. The value `speed: "fast"` is not dropped between attempts, and the second model may not offer fast mode. The component behind this is client-side fallback, a beta middleware in the Claude SDKs for the Messages API, which sends your original request to each fallback model in turn until one answers or none remain.